**Design note: standardizing diligence output across a deal team in Claude Cowork**

*Problem.* Several lawyers review one data room, and their issues lists need to read alike and stay current while the seller keeps uploading.

*Prepared skills.* The Corporate Legal plugin for Claude Cowork offers two starting formats. Running `/diligence-issue-extraction` over VDR (data room) documents yields findings in house memo format, extracted according to house categories and materiality thresholds. Running `/tabular-review` yields a table in which rows are documents, columns are data points, and each cell carries a citation to its source.

*A skill of the team's own.* A lawyer can also explain the team's rules to Claude during a diligence task, for instance the summary format and the provisions flagged on every deal, and then prompt "Make what we've done in this task so far into a skill called /data-room-review". The skill should be reviewed, and saved if Claude has not done so. Once shared with teammates, it carries the request list, format and flagged provisions to everyone, so the room is run one way regardless of who reviews which folder.

*One current copy.* A summary becomes stale with the next upload. Claude Cowork can publish the document index and material-issues list as an artifact, so the deal team has one link to follow. The same request can tell Claude to re-run it against the connected data room and maintain a short "what's new since the last run" note at the top.